Asked by a developer reviewing a teammate's pull request:

"This PR adds the advisor tool to our Claude API request, but I can't find any function that implements it. Shouldn't there be a handler somewhere that runs the advisor and posts the outcome back?"

Answer: The PR is not missing a handler. The advisor tool, which is in beta on the Claude API, is a server-side tool. Your application never executes it, and it sends no `tool_result` block back for it, so the round-trip you know from custom tools does not apply. What the PR should contain is the tool declaration naming the advisor model and the beta flag. In the Go SDK, those are `anthropic.BetaAdvisorTool20260301Param` in `Tools` and `anthropic.AnthropicBetaAdvisorTool2026_03_01` in `Betas`. Check the model pair as well: the advisor must be >= the request's top-level model, or the API returns 400.